The config file of a theater box-office assistant has two slots for every model: a short name for staging, and a long name ending in a date for production. Filling in the row for Claude Opus 5.6, the developer finds only a short name and leaves the production slot empty, waiting for the long one to turn up.

There is nothing to wait for. `claude-opus-5-6` is a fixed model ID. It carries no date suffix, and no separate alias exists beside it, so a single string names the model on the Claude API:

```text
staging:    claude-opus-5-6
production: claude-opus-5-6
```

If the config loader insists that production names end in a date, the developer should relax that check rather than make up a suffix. The two-name habit simply doesn't apply to Claude Opus 5.6.